Holding a Business Associate Agreement (BAA) doesn't mean that every Claude workspace can take protected health information (PHI). One beta offering sits outside the BAA and lacks HIPAA eligibility, so PHI must not go to any workspace that uses it. That offering is Enterprise Frontier Safeguards (EFS), the Zero Data Retention option for eligible organizations using Claude's most capable models.